**Too chatty here, too quiet there**

Beatriz runs an events team in Slack. Claude keeps joining a brainstorming thread, speaks up unasked in the social channel, and skips untagged venue questions in the logistics channel. She has considered removing it altogether.

Claude Tag offers three ways to change how much it replies on its own:

- Quiet a single thread, which suits the brainstorm.
- Turn unprompted replies off for a whole channel by selecting **Only when @-mentioned** in that channel's **How Claude participates** setting. Claude can still reply untagged in threads it's already part of.
- Tell Claude, in the logistics channel, which kinds of untagged messages to answer, and ask it to remember.

Work that Claude does on a schedule rather than in reply to a message, such as a weekly summary, is a routine, and routines have their own separate controls.